Vibe.co's Claude marketplace listing describes the controls on what Claude can see and do under the words "You stay in control." It says Claude only sees the advertisers that the user's Vibe login can access, and that new campaigns are saved as drafts. Three actions always ask the user to approve before anything goes live or spends money: publishing, resuming a campaign, and changing its budget.